**I'm new to AI tools and keep seeing the name Claude Academy. What is it for, and where did the thinking behind it come from?**

Claude Academy is for learning to use AI well. Anthropic describes it as giving users "the educational tools they need to learn how to use AI effectively." As for its origins, Anthropic says that the company's own approach to teaching and learning influenced how Claude Academy was developed. Anthropic covers this in a post titled "Anthropic’s approach to teaching and learning AI," which highlights why it is launching Claude Academy and how that approach shaped the result.